**I confirmed cache hits when I set up Claude prompt caching. Is one check enough?**

No. Verify again whenever the code that assembles your prompt changes, because a later edit can break caching without any error from the Claude API. Better still, make the check permanent. One option is monitoring on the response `usage` fields. The other is an integration test that sends an identical request twice, with caching enabled, and asserts that the second one reads from cache.

In Python, where `response` is the result of that second identical request:

```python
assert response.usage.cache_read_input_tokens > 0
```

The `cache_read_input_tokens` field counts tokens served from cache, so a zero there fails the test and exposes the regression.